Kofi, a DevOps engineer on a seven-person team, has two questions before connecting a hosted memory service to Claude. He wants to know how much information reaches the outside server. He also wants to know what happens if a tired colleague tries to store an access key as a team note.

KoalaFix's listing in the Claude marketplace speaks to both. KoalaFix is a shared memory for software teams, which AI assistants reach on one hosted server over MCP. According to the listing, that server receives only what Claude sends in a tool call, meaning a use of one of its tools such as `remember` or `save`. The listing also says the server refuses notes that look like secrets or keys, so the colleague's note would be refused if it looks like one.